Roughly $1.30 USD versus $5.18 USD is the gap for 1,000 one-megapixel (1000x1000 px) images on two Claude models. The lower figure belongs to Claude Haiku 4.5 (standard tier, $1 USD per million input tokens) and the higher to Claude Opus 5.6 (high-resolution tier, $4 USD per million). Larger pictures raise the bill further: 1,000 images at 3840x2160 px come to about $19.14 USD on Claude Opus 5.6. Every one of these estimates is the model's input-token price times the visual-token count, a visual token being one 28×28-pixel patch.